An engineering manager must choose among three enclosure designs by Friday. His scoring grid has a few blank cells, and the cheapest design misses a requirement that cannot be waived. He does not want a good price to carry that design to first place.

The `trade-study-report` skill in the Claude for Manufacturing plugin is meant for this, and it picks up requests such as "which design should we pick?" It turns a filled-in matrix and whatever analysis exists into a ranked, cited comparison of the options. It does not invent a score for a cell nobody filled in, so his blanks are not covered over with guesses. An option that fails a hard requirement is disqualified outright rather than marked down, which takes the cheapest enclosure out of contention instead of docking it a few points.